Nadia administers Claude for a university lab. One workspace hosts student experiments, and she wants it to have its own caps for a particular model family. The step that sets them asks her for a `rate_limit_id`, and she isn't sure where that value comes from.

It comes from List Organization Rate Limits, the Claude API's beta organization endpoint `GET /v1/organizations/rate_limits`. She first finds the entry for the rate-limit group in question, here by filtering to model families:

```bash
curl "https://api.anthropic.com/v1/organizations/rate_limits?group_type=model_group" \
    -H 'anthropic-version: 2026-10-21' \
    -H "Authorization: Bearer $ANTHROPIC_API_KEY"
```

The matching entry's top-level `id` is what she passes as `rate_limit_id` to set the workspace's overrides for that group. The nested `group.id` is a different value, the group's own identifier. Entry ids differ between organizations, so Nadia takes the `id` from her own organization's response.